With only one signing key in play, the developer of a fitness-coaching app saw no reason to label it. The JWTs from the app's token signer have a header containing just the algorithm, and Anthropic rejects them even though the signature is correct.

The app reaches the Claude API through Workload Identity Federation (WIF), which verifies each JWT before issuing a short-lived Anthropic access token. The JWT header must carry a `kid` (key ID) that matches a key in the issuer's JSON Web Key Set (JWKS). Anthropic rejects tokens without `kid`. A valid header looks like this, with a key in the JWKS carrying the same ID:

```json
{ "alg": "ES256", "kid": "coach-key-1" }
```

A JWT signed with a key missing from the JWKS gets `401 authentication_error`. In `inline` JWKS mode, the issuer has to be updated with rotated keys.